**Prompts versus Skills**

Prompts, the natural-language instructions given to Claude during a conversation, are described as reactive and ephemeral in Anthropic's "Skills explained" guide of March 5, 2026. They fit one-time instructions, immediate context and conversational back-and-forth. Skills, by contrast, are described as proactive, since Claude knows when to apply them, and as persistent across conversations. They fit procedures or expertise that will be needed repeatedly. The guide also recommends combining them: Skills lay down the foundational expertise, and prompts add the specific context and refinement for each task.